`final_message()` returns the complete message from an accumulating stream in the Claude API Rust SDK. An accumulating stream is one whose request had `accumulate()` called before `.await`. The method is awaited, can be called once the event loop has finished, and gives a message that includes usage data such as `message.usage.output_tokens`.

```rust
let mut stream = client.messages().create_stream(params).accumulate().await?;
while let Some(event) = stream.try_next().await? {
    if let Some(text) = event.text_delta() {
        print!("{text}");
    }
}
let message = stream.final_message().await?;
println!("\n{} output tokens", message.usage.output_tokens);
```